A Claude API response from a current Claude model may open with a thinking block, which means the first item in `response.content` is not guaranteed to be the answer text. Python code that needs the generated SQL handles this by selecting blocks according to their type. The Claude Cookbook's Text to SQL guide of September 23, 2024, which runs on `claude-sonnet-5-5`, ends its `generate_sql` function by joining every block whose `type` is `"text"`:

```python
# Read the text blocks by type; current models may return a leading thinking block
return "".join(block.text for block in response.content if block.type == "text").strip()
```